CLAUDE.md instructions in Claude Code can age as models improve, Anthropic warns in its May 14, 2026 article on large codebases. Guidance written to steer a team's current model through patterns it struggles with may become unnecessary, or actively constraining, when the next model ships. Anthropic's illustration is a rule telling Claude to break every refactor into single-file changes. Such a rule may have kept an earlier model on track, yet it would prevent a newer model from making coordinated cross-file edits that it handles well.